Live-looking keys that begin with `sk_live_` sometimes end up in the shell commands Claude Code runs for Renée, a payments developer. She wants the key stripped out while the command still runs.

A PreToolUse hook, which Claude Code runs before a tool call, can rewrite the call by returning `updatedInput`. This script needs `jq`:

```bash
#!/bin/bash
jq 'if (.tool_input.command // "" | test("sk_live_\\w+")) then {
  hookSpecificOutput: {
    hookEventName: "PreToolUse",
    permissionDecision: "ask",
    permissionDecisionReason: "Replaced a live key with a placeholder",
    updatedInput: (.tool_input | .command |= gsub("sk_live_\\w+"; "REDACTED"))
  }
} else empty end'
```

With `ask`, Renée sees the rewritten command and approves it. With `allow`, it would run without a prompt. `updatedInput` replaces the whole input object, so any field the hook doesn't echo back is lost. The script avoids that by starting from all of `.tool_input` and changing only `command`.